One code path in a museum's visitor chatbot gives Claude Sonnet 5 a ticket-lookup function but forbids calling it for general exhibit questions. The developer assumed that forbidding the call removes any overhead, yet those requests still carry a few hundred unexplained tokens.

When a Claude API request uses `tools`, the API automatically includes a special system prompt that enables tool use. Its size varies with the model and with `tool_choice`, and its tokens are added to the normal input and output tokens when the request's cost is calculated. On Claude Sonnet 5 with at least one tool provided, that prompt is 354 tokens for `auto` or `none`, and 474 for `any` or `tool`.

Choosing `none` while still sending the tool therefore keeps the 354 tokens. For exhibit questions, omit `tools` altogether: with no tools provided, a tool choice of `none` uses 0 additional system prompt tokens.